A reader browsing the test fixtures of Anthropic's oncall-kit GitHub repository will find a thread that reads like a genuine late-night chat: a 02:24 message about a suspicious trunk build, an engineer answering "on it", a revert and a resolution. None of it happened. The names, the June 2026 date and the events were made up, and the title line says so with the label "FICTIONAL — test fixture". That thread is stored at test-fixtures/corpus/threads/INC-2009.md.